# The three states of `claudeInChromeDefaultEnabled` in Claude Code

Chrome integration connects a Claude Code session to the browser. For one interactive CLI session you turn it on with `--chrome`. The global config key `claudeInChromeDefaultEnabled`, saved in `~/.claude.json`, sets what happens when no flag is given. Although it is a Boolean, it has three meaningful states, because leaving it unset differs from writing `false`.

| State | Interactive CLI session | Setup offer | VS Code extension (v2.1.287 or later) |
| :- | :- | :- | :- |
| Unset (the default) | Chrome integration off | Can still appear | Connects when you type `@browser` |
| `true` | On at start, as with `--chrome` | Not applicable | Connects to the browser as the session starts |
| `false` | Chrome integration off | Stopped | Connects when you type `@browser` |

In the CLI, then, unset and `false` both start with the integration off, and the difference is that `false` also ends Claude Code's offers to set it up. In the VS Code extension the two connect the same way. The key reaches VS Code extension sessions only with Claude Code v2.1.287 or later.

A developer who wants the browser in every interactive session writes:

```json
{
  "claudeInChromeDefaultEnabled": true
}
```

None of the states is binding on a single interactive session. The flags `--chrome` and `--no-chrome` take precedence over the key, so `claude --chrome` enables the integration when the key is `false`, and `claude --no-chrome` keeps it off when the key is `true`.